**Q: I'm new to this and short on time. How long does it take before the ip-legal plugin's profile is actually useful?**

The plugin's own claim is about ten minutes for a usable start. The cold-start-interview skill, the setup interview in the ip-legal plugin of Anthropic's claude-for-legal repository, has Claude close with a note that reads: "Ten minutes of setup gets you a working profile. A month of use gets you one that reads like you wrote it yourself."

The profile in question is the practice profile, the document the interview writes about how your IP practice works. The note promises two stages: a working version after setup, and after a month of use a version that reads as if you had written it. Both figures are the note's claims.